A piano-tuning booking service keeps its rules for writing visit reports in a folder, along with a few templates, and its developer wants Claude to pick them up unprompted. Nothing in the folder says what it is for.

The folder can become an Agent Skill, a package of instructions and resources that Claude loads when relevant. Every Skill requires a `SKILL.md` file with YAML frontmatter holding two required fields, `name` and `description`:

```markdown
---
name: tuning-visit-reports
description: Writes piano-tuning visit reports in the company layout. Use when a technician submits visit notes or asks for a customer report.
---
```

The `description` cannot be empty, cannot exceed 1,024 characters and cannot contain XML tags. It must also cover two things: what the Skill does and when Claude should use it. Above, the first sentence states the job and the second states the trigger.